Uninstalling Claude's Slack app can disconnect a workspace from Claude Tag and delete that workspace's data. A Claude Enterprise organization using the beta Claude Tag API shouldn't count on Claude Tag read-only mode to prevent this, because the mode allows the uninstall. What the mode does refuse, while it's on, is a disconnect of a workspace or Enterprise Grid made in claude.ai.